**Moving a computer use integration to Claude Sonnet 5**

Before switching an agent that relies on computer use over to a different model, a developer needs to know whether that model supports the version in the integration. Claude Sonnet 5 supports two: the tool version named `computer_20251124` and the toolset named `computer_toolset_20260801`. An integration written against either identifier is using a form of computer use that Claude Sonnet 5 supports.